**Switching Claude apps doesn't get around a blocked connector tool**

Moving from the browser to another Claude product won't restore a tool that an Enterprise member's custom roles block. The block follows a "Custom" member across Claude on web and desktop, Claude Mobile (iOS and Android), Claude Cowork in the cloud and on desktop, and Claude Code, which rejects the tool and shows it as disabled. Coverage reaches any surface whose connector traffic passes through Anthropic, because server-side enforcement is how connector permissions are applied.